**Submitting an app to the App Store or Google Play through Claude**

Before an agent can submit an app to Google Play or the App Store this way, a Google or Apple developer account has to be connected on expo.dev. The same feature that handles submission also covers cloud builds, which the agent may start, inspect or cancel, and whose logs it may read. These abilities come from the Expo connector, listed on the Claude marketplace.